With a raw schema, Claude's structured output (a reply that follows a JSON schema) arrives in Java as text inside a content block, and the application parses it. The Claude Java SDK example streams `content()`, flattens it down to text blocks, takes the first with `findFirst().orElseThrow()`, and reads `.text()` to get a `String`. Jackson finishes the job through two classes from `com.fasterxml.jackson.databind`, namely `ObjectMapper` and `JsonNode`.

```java
import com.fasterxml.jackson.databind.JsonNode;
import com.fasterxml.jackson.databind.ObjectMapper;

String json = client.messages().create(createParams).content().stream()
    .flatMap(contentBlock -> contentBlock.text().stream())
    .findFirst().orElseThrow().text();
IO.println(new ObjectMapper().readTree(json));
```